An organization's usage tier on the Claude API comes with a cap on monthly spending. Once that amount is reached, calls are rejected, and sending them again or backing off changes nothing until access resumes. No wait time is supplied either, because the `retry-after` header that normally states how many seconds to pause is absent. The status for this condition is HTTP 429, the same code used when a client goes over its requests-per-minute or tokens-per-minute limits, which makes the spend-cap 429 easy to mistake for ordinary throttling.